**I've run this stack for a while and normally put every server setting in the YAML config. For the outbound allowlist on self-hosted Claude Managed Agents with Docker Compose, is it the same routine?**

Not for this one. The hosts that the egress gateway (`cma-egress`, the proxy between sandboxes and the internet) may connect to go in `.env`, in the directory that holds `docker-compose.yml`. The variable is `CMA_EGRESS__ALLOWED_HOSTNAMES`, and commas separate multiple hosts:

```bash
echo 'CMA_EGRESS__ALLOWED_HOSTNAMES=api.github.com' >> .env
```

Use exact public hostnames, without wildcards. Leave `compose.config.yaml` without an `egress` section, since the gateway's own Compose file, `docker-compose.egress.yml`, already supplies the server's other `egress` settings.